Safety Cases, the reports of possible misuse in Enterprise Frontier Safeguards (EFS), work differently in three ways on Claude Models on Google Cloud (Google managed), where EFS is in beta. The bucket paths contain no organization ID, as in `gs://YOUR_BUCKET/review-cases/` and `gs://YOUR_BUCKET/review-responses/CASE_ID.json`. Each Safety Case's ID is a UUID that doesn't start with `rvc_`. Finally, the Safety Cases API isn't available.